**Which plugin-dev skill a request about commands or agents loads**

A request worded "write a subagent", "create an agent", "add an agent", "agent frontmatter" or "autonomous agent" matches the triggers of one skill in Anthropic's plugin-dev toolkit for Claude Code plugin authors, and that skill is agent-development. Requests about commands match a different skill. Wordings like "organize commands", "define command arguments", "command frontmatter", "add a command" and "create a slash command" trigger the toolkit's command-development skill.